**Who clears leftover data from a retired EFS bucket**

Retiring an Amazon S3 bucket from the Enterprise Frontier Safeguards (EFS) beta doesn't empty it. Part of the leftover content expires under the bucket's lifecycle rules, and that part is the Transcripts and Safety Cases stored earlier. Another part waits for a deletion that you perform yourself after Anthropic's access to the customer-owned bucket is gone: the Sealed Safety Data persists until you remove it.